Step 4 of the skill-creator guide in Anthropic's plugin-dev plugin, "Edit the Skill," applies to newly generated and existing skills alike. It reminds the author that the skill is being created for another instance of Claude to use. The guide therefore says to focus on information that would be beneficial and non-obvious to Claude, and to consider what procedural knowledge, domain-specific details or reusable assets would help that other instance execute the tasks more effectively.